The built-in roles of a self-hosted Claude Managed Agents server reserve the lifting of an administrator's pause for administrators. Besides an administrator pausing an agent directly, two cases produce that kind of pause. One is a pause request authenticated with the server API key, since the key counts as an administrator. The other is an administrator pausing an agent that a non-administrator had paused earlier, which transfers the pause to the administrator.